**Halfway through a long agent conversation I need to give Claude a new tool. Do I have to edit `tools` and lose my prompt cache?**

No. On the Claude API there is a beta for this, enabled with the `inline-tools-2026-09-15` header. It lets you define a tool inside a mid-conversation system message, meaning a system message placed partway through the conversation. A `tool_addition` block in that message can carry the complete definition:

```
tool: {"type": "tool_definition", "definition": {...}}
```

This way you can add a tool, change a tool's schema, or move a server tool to a newer version, all without editing `tools` and without invalidating the prompt cache. If you prefer not to inline a full definition, the same beta header also covers adding and removing tools by reference.